**Terraform layout for three EFS buckets?**

*One AWS account, three buckets, Enterprise Frontier Safeguards. Allowed? One folder OK?*

Three buckets are allowed, but one folder isn't enough. Enterprise Frontier Safeguards (EFS), a beta offering that writes safety data to storage you own, lets you connect more than one bucket in the same AWS account. The condition is that every bucket is set up separately: each one needs its own Terraform folder or its own CloudFormation stack. With Terraform, your three buckets mean three folders. If you went with CloudFormation instead, you would deploy three stacks, one for each bucket you connect.